**Skipping the hand-written paging loop**

A pet supply marketplace has accumulated many host rules for Claude, and a developer begins writing code to request them page by page before inspecting one in detail.

The Python SDK handles the paging. Through the Claude Tag API (beta, Claude Enterprise organizations only), `list` returns a Bundle's domain entries, its allow and block rules for hosts, as a paginated list with the newest first. Iterating fetches more pages as needed.

```python
client = anthropic.Anthropic()

for domain in client.beta.organization.claude_tag.bundles.domains.list(
    "capp_011CZkZjLP1cWxj5EtMmdgbq"
):
    print(domain.id, domain.match.hosts)

domain = client.beta.organization.claude_tag.bundles.domains.retrieve(
    "apr_01Tk7mWb4XcQ9dF2yLs8Vn3e",
    bundle_id="capp_011CZkZjLP1cWxj5EtMmdgbq",
)
print(domain.match.hosts)
```

`retrieve` reads a single entry: the `apr_` ID from the list goes first, and the Bundle's `capp_` ID goes in `bundle_id`. Hosts that credentials allow don't appear in the list.